An IT administrator at a university lab is asked to flip a repository setting so that an automated reviewer can open pull requests containing its fixes. He wants to know what else the setting permits and whether he can decline.

The tool is the pull request review crew, the `pr-review-crew` quickstart in anthropics/claude-quickstarts, which can offer fixes as one stacked pull request on top of the reviewed one. To let it open that pull request, he may turn on "Allow GitHub Actions to create and approve pull requests" in the repository's Actions settings. The setting is off by default, and it also lets any workflow approve pull requests.

It is optional. With it off, the crew still pushes the branch, and its comment links to GitHub's form so a person can open the pull request.